The **Enable for your organization** toggle for Claude Cowork, in Organization settings > Cowork, is an organization-wide setting on Team and Enterprise plans. It does not pick out individual teams. Enterprise plans have a finer option alongside it: groups and custom roles can be used to enable Cowork for specific teams.